**Troubleshooting: a Claude Code command is not in my `/` menu**

*Symptom:* You type `/` in Claude Code and a command that a colleague uses is absent.

*Cause:* Availability depends on platform, plan and environment, and several commands have a minimum version. Check the entry that matches your case.

- **`/access`** needs a Claude subscription and Claude Code v2.1.334 or later. It opens a read-only list of the verification programs your account is in, such as the Cyber Verification Program.
- **`/auto-mode-setup`** has a minimum version that varies by plan. Pro, Max, Ultra and Team plans need v2.1.228 or later, or v2.1.233 or later on native Windows. An Enterprise plan or a Claude Console API key needs v2.1.283 or later. The command drafts `autoMode.environment` entries from your project and recent sessions for you to review and save to user settings.
- **`/big-bets [area or idea]`** needs v2.1.354 or later and is rolling out gradually, so a recent enough version may still not list it. It starts a cloud session to find the work that could make or save you the most money.
- **`/artifacts`** is available where artifacts are. It lists those you own or that are shared with you, with options to attach one to the session, open it in your browser or copy its link.
- **`/artifact-capabilities`** is a bundled skill offered in only some sessions that have artifacts. It loads the reference for runtime capabilities a published artifact can use, such as calling your connectors or offering a file download, including which ones your account has.
- **`/artifact-diagramming`** is also a bundled skill offered in some sessions that have artifacts, and it requires v2.1.221 or later. It loads guidance on when a diagram helps, what to draw, and how to write inline SVG legible in light and dark themes.